**Once I connect Meeting.ai, Claude can search everyone's meeting notes at my company, right?**

Not automatically. With the Meeting.ai connector, Claude can see only the meeting notes that your own Meeting.ai account can access. Your account's access sets the boundary, so notes that you cannot reach in Meeting.ai are also out of Claude's view. As an example, if you ask Claude to brief you on last week's pricing decision and the notes from that meeting are available to your Meeting.ai account, Claude can draw on them. If those notes are not accessible to your account, connecting it to Claude does not open them up.